A developer running a tabletop game companion on the Claude API sees a long campaign chat suddenly fail with a 400 error:

```text
messages.1.content.0: Invalid `signature` in `thinking` block. The block is bound to a different conversation. Remove the block, or set `thinking.block_binding.prefix_mismatch_behavior` to "drop_block".
```

This message comes from the prefix check in preserved thinking, which tests whether the content before a thinking block has changed since Claude produced that block. It applies to models such as `claude-opus-5-5` and `claude-sonnet-5-5`. The block fails when something ahead of it changed afterward, or when a thinking block between others was left out or moved.

The opening path, here `messages.1.content.0`, locates the failing block. The message can go on to name what changed, so the developer should read it to the end before searching the game's history-building code.